Oleg administers developer tools at a logistics firm on an Enterprise plan. He wants to decide himself which plugins may send messages into employees' Claude Code sessions, rather than accept the standard selection.

Such plugins are called channel plugins, and the setting for choosing them is `allowedChannelPlugins`. It belongs in managed settings only, the ones an organization deploys. Each entry names a plugin and the marketplace it comes from. While the key is unset, Claude Code uses the default Anthropic allowlist. Once Oleg sets it, his list replaces that allowlist.

The list does nothing until channels are permitted for the account through the `channelsEnabled` gate. On Team and Enterprise plans, and on Anthropic Console accounts with managed settings, passing the gate means `channelsEnabled: true`. Since his firm is on Enterprise, Oleg has to deploy both keys for his list to take effect.